To block a built-in tool or a path for Claude in Claude Desktop on a third-party (3P) deployment, list a tool name or a permission rule like `Read(//etc/**)`, writing full paths with a leading `//`. The list is `disabledBuiltinTools`, an object array supported since 1.2581.0. Its reach has limits. Relative rules stop at a project folder in the app's Code part, and `Bash(…)` rules work only in Code and skip `PowerShell`. Shell commands honor file-path rules incompletely, and command rules form no security boundary. A denied folder is hidden from Code's shell only by Code's sandbox (`allowedWorkspaceFolders`), with the full path denied.